**User control and admin control over local access in Claude Desktop's browser: a comparison**

Two different controls bear on whether a site opened in Claude Desktop's built-in browser can reach the local network. One belongs to the user and the other to admins. They differ in who holds them, where they apply and what they cover.

| | User control | Admin control |
|---|---|---|
| Name | Local network access | `builtinBrowserBlockedDomains` |
| Who uses it | The person using Claude Desktop | Admins on third-party deployments |
| What it does | Keeps the user's choice about whether a site may reach the local network | Blocks devices |
| Apps on the computer | Covered by the user's choice | Cannot be blocked |
| Devices on the network | Covered by the user's choice | Can be blocked |

On the user's side, the built-in browser lets a person allow a site to reach their local network, and it does so one site at a time. That choice stays in the per-site Local network access setting, which sits in the browser's menu.

The admin control has a narrower reach. With `builtinBrowserBlockedDomains`, an admin on a third-party deployment of Claude Desktop can block the built-in browser from reaching devices on the network. Local apps, meaning apps on the user's own computer, are outside what that setting can block.